**Everything else we run is on Kubernetes. Any reason not to deploy the Claude Code Agent Proxy as a pod too?**

The self-hosted Agent Proxy, currently in public beta, runs either on a Linux VM or in a Kubernetes pod. Choose the pod only when two conditions are true before you put any key into a Secret. First, nothing else can read the proxy's secrets. Second, nothing else can change the proxy. Both conditions make an exception for the cluster's own controllers and administrators.

When you can't confirm both, deploy on a VM, and keep the Agent Proxy key out of that cluster entirely. Review the proxy's limits before you set it up.